In a podcast show-notes generator, the error handler has a branch meant to catch the moment when caching fails because the final piece of a request cannot be cached. After weeks in production, the branch has never run, and the developer suspects it is broken.

The branch has nothing to catch. With automatic prompt caching on the Claude API, enabled by a top-level `cache_control` field, the system looks for a block on which to place the breakpoint, the point up to which the prompt is cached. When the last block is not an eligible target, it walks backward to the nearest eligible block without reporting anything. When it finds no eligible block at all, it skips caching for that request.

Since neither outcome raises an error, the developer should read the response's `usage` object instead: `cache_creation_input_tokens` counts tokens written to the cache, and `cache_read_input_tokens` counts tokens served from it.